A QA tester at a car rental firm is writing test cases for shared browsing between renters and support staff. She wants to know what should happen when a renter opens the terms in a new tab or hits reload mid-conversation.

The `zoom-cobrowse-sdk` skill in the Zoom plugin for Claude gives the expected behavior of the Zoom Cobrowse SDK. With multi-tab persistence, the session continues when the customer opens new tabs. With auto-reconnection, the session recovers from a page refresh, within a 2-minute window. The SDK also emits real-time session events for state changes, which gives her something to check as a session changes state. One prerequisite affects her test setup: third-party cookies must be enabled for refresh reconnection, and privacy mode may limit certain features. Her reload test should keep cookies enabled and stay inside the two minutes.